**Timeline: from entering Step 4 to IRB submission in the clinical-trial-protocol skill**

This sequence follows a draft protocol through the later stages of the clinical-trial-protocol skill, which belongs to the healthcare plugin in Anthropic's GitHub repository anthropics/healthcare.

**Before Step 4 can proceed.** Step 4, named Clinical Protocol Operations and Statistics, depends on earlier work. If Step 3 is incomplete, the skill has Claude report an error showing the current `step_3_status`. A separate error covers the case where `waypoints/02_protocol_foundation.md` and `waypoints/03_protocol_intervention.md`, the required section files, cannot be found.

**During Step 4.** The final sections of the protocol are written. The subskill's closing notes state that all sections exist at this point but have not been concatenated.

**At the close of Step 4.** Claude is told to show a short summary. It names the intervention, gives the protocol version and date, reports completion, lists the generated sections, and states the size of the operations file. It also carries a DRAFT disclaimer and the sample size results, which in the example are the primary endpoint, sample size per arm, total enrollment target, power and alpha.

**Step 5.** The user must move on to this step, which produces the assembled protocol at `waypoints/protocol_complete.md`. It is the first of the next steps in the example summary.

**After Step 5.** The example summary orders the remaining work as follows: review the complete protocol, have a biostatistician validate the sample size calculation, submit to FDA for a Pre-Submission meeting if applicable, and submit to the Institutional Review Board (IRB) for approval.